**If I retitle the same session twice in the Python Agent SDK, will that break anything? I've been guarding against it.**

The guard isn't needed. `rename_session()` works by appending a custom-title entry to the session, so repeated calls are safe and the most recent title wins.

```python
def rename_session(
    session_id: str,
    title: str,
    directory: str | None = None,
) -> None
```

The function is synchronous and returns `None`. Pass the session's UUID and the new title. `directory` is an optional project directory path, and leaving it out searches all project directories.

```python
from claude_agent_sdk import rename_session

sid = "550e8400-e29b-41d4-a716-446655440000"
rename_session(sid, "Draft")
rename_session(sid, "Billing cleanup")  # this title wins
```